# What a file transfer target is, and what its URL must look like

Claude connectors can receive files from users and return files to them through File Uploads and Downloads (`io.modelcontextprotocol/files`), an experimental MCP extension that can still change in breaking ways. The unit of the exchange is the target: an object in the MCP server's response that tells Claude where to send or get one file. Upload targets and download targets follow the same rules.

The address uses `https` on port 443. Its host name resolves to public IPv4 addresses and presents a certificate from a public certificate authority. The connection runs on TLS 1.3, or on TLS 1.2 with an ECDHE suite that uses AES-GCM or ChaCha20-Poly1305. A domain that the developer owns is the preferred place for the host.

Authorization travels in the URL itself, for example as a short-lived signature, and the target's `credentials` field is `"omit"`. When temporary credentials such as a cloud role's sign the URL, they must last at least as long as the URL does. Whoever holds the URL can use it until it expires, so each URL works for one file and for one direction, either the upload or the download.

Spaces and other characters that a URL's query can't contain are percent-encoded, and `#` is left out. The `headers` field lists only what the storage needs, with each name appearing once. Among the headers that Claude refuses are `Authorization`, `Cookie`, `Host`, `Content-Length`, `Date`, and `User-Agent`. A target has no fields beyond those that the extension defines.

Finally, the storage answers at that exact URL, because a redirect fails the transfer. Nothing may stand in front of it: no sign-in page, no bot challenge, and no filter on `User-Agent` or source address.